Deciding whether a Claude feature can be used on Microsoft Foundry under zero data retention takes three lookups. First, see whether Anthropic's feature eligibility table marks the feature as eligible. Second, confirm in Foundry's feature support list that Microsoft Foundry offers it. Third, review the published exclusions. These checks reflect the scope of legacy zero data retention (Legacy ZDR), whose coverage on Foundry is limited to features marked eligible.